**How strictly each result is tested in the clinical-trial-protocol skill**

The clinical-trial-protocol skill in Anthropic's anthropics/healthcare repository is a Claude Code skill that drafts preliminary trial protocols. Its Step 4 operations reference applies different statistical standards to different parts of Section 9.4, depending on what each analysis is for.

Baseline comparisons get no test. The arms are described side by side and no p-values are presented. The skill's reasoning is that randomization ensures balance, which makes hypothesis testing at baseline inappropriate.

Interim efficacy looks are controlled tightly. The protocol uses a group sequential design with O'Brien-Fleming or Lan-DeMets alpha spending, so that the overall alpha (the false-positive rate) stays at 0.05 across all looks. Futility is judged by conditional power, and the trial stops below a chosen threshold, for which 20% is the example. Safety has no formal boundary: the DSMB (data and safety monitoring board) reviews unblinded data.

Subgroup analyses sit at a looser level. They explore whether the treatment effect is consistent across pre-specified groups, namely age (<65 vs ≥65 years), sex, race/ethnicity, baseline disease severity and disease-specific groups such as biomarker status, disease stage or prior treatment. They are hypothesis-generating, not confirmatory. A treatment-by-subgroup interaction with P < 0.10 counts as suggestive. That level is more lenient than 0.05 because interaction tests have low power, and any such finding is described with a note that it is exploratory.

Exploratory analyses in Section 9.4.9 are neither powered nor adjusted for multiplicity. They include exploratory endpoints, biomarker correlations, labeled post-hoc subgroups, responder analyses, dose-response analyses and longitudinal models. Their purpose is to suggest hypotheses for future studies, and the protocol reads them with caution because false positives are a risk.